A developer on a climbing gym's class-booking agent reuses a certificate template from the gym's website, with the company hostname as the only name on it. The certificate is brand new, but the secure session to the relay is refused.

MCP tunnels on Claude Platform (research preview) use inner TLS, a TLS layer from Anthropic to the proxy that fronts the upstream MCP servers. When Anthropic rejects the proxy's certificate, the proxy logs `tls handshake failed`. The name on the certificate is one thing to check: its Subject Alternative Name must match the wildcard `*.<tunnel-domain>`. The assigned domain is shown on the tunnel detail page.

The developer reissues the server certificate with that wildcard, then confirms the other two conditions: it hasn't expired, and its signing CA is registered with Anthropic for this tunnel.